**One escaping helper for every tool result?**

*I'd like a single Python function that cleans whatever my Claude API tools return: fetched pages, emails, and the repo files Claude edits.*

Apply it to the pages and emails, but not to the repo files. For third-party text, replace `<` with `&lt;` and `>` with `&gt;` before the text goes into the tool result:

```python
escaped = text.replace("<", "&lt;").replace(">", "&gt;")
```

Text that Claude must see exactly is the exception, and source code that it edits is the standard example. Pass that through unescaped. Escaping lowers the risk of prompt injection without removing it, so pair it with saying where the text came from, and keep risky steps such as payments or deploys gated in your own code.